If an outside service echoes an API key or password in its reply, Claude sees that value, because Claude reads the service's responses. This is the exception to how secrets are handled for Claude Tag Bundle credentials. Otherwise, Claude Tag does not give the secret to Claude. You also can't read it back through the Claude Tag API, the beta API for Claude Enterprise organizations, since none of its responses contain it.